Claude Models on Google Cloud (Anthropic managed) is accessed through the `AnthropicGoogleCloud` client in the Claude SDKs. Anthropic documents this client for each language, along with its credentials and settings. The offering does not support every feature: some are unsupported, and that list is worth reading before an application is designed to run there.